**I always pictured property managers out walking units and handling repairs. Messaging is a small slice of their day, right?**

Not according to Teddy Ho, Principal Product Manager at AppFolio, a real estate software company. In Anthropic's case study on AppFolio's use of Claude, Ho is cited as saying that property managers spend up to half their workday on communications. Those communications go to three groups: residents, owners, and vendors. The figure is an upper bound ("up to half") and it is Ho's claim. The study describes the daily traffic as ranging from urgent maintenance requests to sensitive policy discussions.